I copied the session streaming URL for a single thread and used `.../threads/{thread_id}/events/stream`. Is that the right path in Claude Managed Agents on Amazon Bedrock?

It isn't. The thread stream path ends in `/stream` directly after the thread ID, with no `/events` segment. Only the session-level stream ends in `/events/stream`. Compare the three paths:

```
GET /anthropic/v1/sessions/{session_id}/threads/{thread_id}/events
GET /anthropic/v1/sessions/{session_id}/threads/{thread_id}/stream
GET /anthropic/v1/sessions/{session_id}/events/stream
```

The first lists a session thread's events, the second streams that thread's events, and the third streams the session's events. When reading thread events by either method, handle both `user.tool_result` and `agent.tool_result`, since a built-in tool call's result can be either one.